**Which Tropic tools in Claude deal with existing contracts and overlapping spend?**

Four of Tropic's tools are named for that area. For contracts, the Tropic listing in the Claude marketplace shows `list_contracts` and `query_contract_documents`. For redundant spending, it shows `list_redundant_spend` and `get_redundant_spend`. By name, the first pair covers listing contracts and querying contract documents, while the second pair covers listing and getting redundant spend. They belong to the set of 14 tools offered by Tropic, a plugin whose tagline is "Save money on Software + AI contracts".